Six tools in Ingrid's MCP server for a ferry operator each repeat their own request code, and failures come back worded six different ways. She wants the plumbing in one place.

For projects already on v1 of `@modelcontextprotocol/sdk`, the Node/TypeScript guide in Anthropic's mcp-builder skill advises extracting common functionality into reusable functions, and its complete example has two. The generic `makeApiRequest<T>` calls axios with a 30000 ms timeout and JSON headers. `handleApiError` turns errors into clear messages: 404 means resource not found, 403 permission denied, 429 rate limit exceeded, and the code `ECONNABORTED` a request timeout. The example also sets `CHARACTER_LIMIT = 25000`, the maximum response size in characters.

```typescript
const CHARACTER_LIMIT = 25000;

// inside makeApiRequest<T>
const response = await axios({
  method,
  url: `${API_BASE_URL}/${endpoint}`,
  data,
  params,
  timeout: 30000,
  headers: {
    "Content-Type": "application/json",
    "Accept": "application/json"
  }
});

// inside handleApiError
case 429:
  return "Error: Rate limit exceeded. Please wait before making more requests.";
```